A long Slack thread among a nonprofit's event committee has finally settled the venue, the date and the caterer. Volunteer lead Oskar now faces copying scattered messages into a document so the board can see what was decided and why.

Oskar can hand this to Claude Tag, Claude in Slack, which turns a discussion into a finished piece of writing. From a thread it can produce a decision doc, a status memo, a ticket, a send-ready reply, or a hosted web page. He mentions `@Claude` in the thread and names the output he wants, in this case a decision doc for the board. Anyone can use this, and no connection (a tool an admin links for the channel) is required. Drive or an issue tracker is optional.